Structured outputs, Claude's feature for constraining output to a JSON schema, lists these supported model IDs:

* Fable: `claude-fable-5-2`, `claude-fable-5-1`, `claude-fable-5`
* Mythos: `claude-mythos-5-2`, `claude-mythos-5-1`, `claude-mythos-5`, `claude-mythos-preview`
* Opus: `claude-opus-5-6`, `claude-opus-5-5`, `claude-opus-5`, `claude-opus-4-8`, `claude-opus-4-7`, `claude-opus-4-6`, `claude-opus-4-5-20251101`
* Sonnet: `claude-sonnet-5-6`, `claude-sonnet-5-5`, `claude-sonnet-5`, `claude-sonnet-4-6`
* Haiku: `claude-haiku-5-5`, `claude-haiku-4-5-20251001`

Being on the list doesn't mean identical behavior. Claude Mythos Preview and models numbered 5.5 or lower differ from later models in responses, schema rules and complexity limits.